**My understanding is that a claude.ai login expires 28 days after I sign in, full stop, so I'll get kicked out about once a month even though I use it daily. Correct?**

No, the clock isn't fixed to the day you logged in. A Claude web session does start with a 28-day duration, but activity extends it. When you take any action on claude.ai, even something as small as reloading the page, the session is automatically refreshed every hour so that it lasts 28 days from that point in time. The 28 days therefore describe how long you stay logged in while inactive on the web app, and daily use keeps moving the end date forward.